In-memory, encrypted and short-lived does not mean eligible for zero data retention (ZDR). One Claude API feature keeps the conversation, system prompt and tools only in memory under a server-managed encryption key, never puts them in durable storage, and removes them within 1 hour of last use, yet it is outside ZDR and outside HIPAA readiness. That feature is message threads, used by sending `thread` to `/v1/messages`. An organization's other ZDR-eligible features are unaffected when it uses threads.